Dmitri is feeding an inspection camera from a workshop into a Zoom session through a Windows app. His frames arrive as NV12, a YUV format, so he has no separate U and V buffers to pass. He is also unsure which length to report and which rotation values are accepted.

According to the Zoom plugin's Windows Send Raw Video example (anthropics/knowledge-work-plugins), the `uBuffer` and `vBuffer` arguments of the Zoom Video SDK's `sendVideoFrame` can be `nullptr` for NV12. `frameLength` is the size of the Y plane, width × height, and `rotation` takes 0, 90, 180 or 270.

```cpp
ZoomVideoSDKErrors sendVideoFrame(
    char* frameBuffer,     // Y plane or full frame
    char* uBuffer,         // U plane (can be nullptr for NV12)
    char* vBuffer,         // V plane (can be nullptr for NV12)
    int width,             // Frame width
    int height,            // Frame height
    int frameLength,       // Y plane size (width * height)
    int rotation           // 0, 90, 180, 270
);
```

The example's own send loop passes three I420 planes, `ySize` as the length and 0 as the rotation.